**The Bedrock sample for self-hosted Claude Managed Agents has some lines commented out. Safe to leave them like that?**

Yes, unless the defaults don't fit your account. This is the block for Amazon Bedrock:

```yaml
inference:
  provider: bedrock
  region: us-east-1
  #model_id_prefix: global.anthropic.
  #model_id_overrides:
  #  claude-opus-5-6: us.anthropic.claude-opus-5-6
```

The active lines select Bedrock and a region, with `us-east-1` as an example. The commented settings are optional. Left alone, the server puts `us.anthropic.` in front of each model ID, and the result names a cross-region inference profile. Uncomment `model_id_prefix` when you want another family of profiles, such as `global.anthropic.`. Uncomment `model_id_overrides` when your account has a model under a different ID from the one that the server sends.